**Commands to fetch the Claude Desktop SSH helper for a manual install?**

The SSH helper is the remote server that Claude Desktop runs on a host for SSH remote sessions. To preinstall it on Linux hosts, work in an empty folder on a Linux machine that can reach `downloads.claude.ai`. Set `HELPER` to the `SSH helper version` from the Claude Desktop release notes for the release that your devices will run:

```bash
HELPER="<SSH helper version>"
HELPER_BUILD=linux-amd64   # linux-arm64 where uname -m on the host prints aarch64
curl -fsSL -o helper-manifest.json "https://downloads.claude.ai/claude-ssh-releases/$HELPER/manifest.json"
curl -fsSL -o claude-ssh.zst "https://downloads.claude.ai/claude-ssh-releases/$HELPER/$HELPER_BUILD/claude-ssh.zst"
zstd -d claude-ssh.zst -o server
```

The last command unpacks the download to a file named `server`, which is the file you install on the host. Keep `helper-manifest.json` and `claude-ssh.zst`, since both are needed to check the checksums before installing.